The owner of a small bakery posts to several social networks and is tired of opening each one separately to plan the week. She already talks to Claude about her business and wonders whether it could handle her posting from one place.

Buffer is a social media tool for planning, scheduling and analyzing posts, and it is listed in the Claude Marketplace at claude.com/marketplace/plugins/buffer. The listing page has an "Add to Claude" link. The connection is made a single time: after that, Claude can work across every channel in her Buffer account. She does not have to set up one link per network, because the connection is to the Buffer account that holds the channels.